A travel booking company has confirmed that its new cluster serves Claude's calls to the fares tool. The old cluster, deployed with Helm, now has to be shut off cleanly.

To stop a Helm install of a Claude Enterprise MCP tunnel, scale the deployment to zero, wait for the gateway pods to be deleted, and then uninstall. Use the departing install's own cluster context and name:

```bash
kubectl -n mcp-tunnel scale deployment/mcp-tunnel --replicas=0
kubectl -n mcp-tunnel wait --for=delete pod --timeout=330s \
  -l app.kubernetes.io/instance=mcp-tunnel,app.kubernetes.io/component=gateway &&
  helm uninstall mcp-tunnel -n mcp-tunnel
```

The `&&` means `helm uninstall` runs only when the wait succeeds within 330 seconds. If the wait times out, check `kubectl -n mcp-tunnel get pods` for a stuck pod before running the commands again. Installs managed by Argo CD or `kubectl apply` leave out `helm uninstall` and the `&&` before it.